**Case sensitivity as a host property for agent memory**

A case-sensitive filesystem treats names that vary only in upper and lower case as separate files. Anthropic recommends one for hosts running a Claude Managed Agents self-hosted worker with memory stores (beta), because it lets memory paths like `Todo.md` and `todo.md` exist side by side once the worker downloads the store. This is a recommendation rather than a hard requirement. It matters on Macs, whose volumes are case-insensitive by default and therefore make such paths collide.